A change manager has sent three emails asking employees to bring over their old conversations from Claude for Government Web, and many still haven't. She asks the administrator whether there is a better nudge than another message in a crowded inbox.

Claude for Government has a built-in reminder. An administrator turns on the **Show the Claude for Government Web import banner** switch on the **Config** page. The banner reminds users about the Claude for Government Web import, which copies a person's own conversations and projects into Claude Desktop. The switch is only a reminder: each user still runs the import themselves, once their Claude Desktop is up to date.